Priya has taken over a contract-review tool from a colleague who left the company. The tool uploads PDFs to the Claude API, but the spreadsheet where the colleague tracked those uploads stopped being updated months ago. She wants to see what is actually stored.

The Claude API's List Files endpoint answers that question. It is a `GET` request to `/v1/files`, and it returns metadata about files. The response has two parts. The `data` field is an array of FileMetadata objects, each describing one file with details such as its ID, original filename and size. The `next_page` field is a cursor for fetching the following page, and it is null when there are no more results.

```bash
curl https://api.anthropic.com/v1/files \
    -H 'anthropic-version: 2026-10-21' \
    -H "Authorization: Bearer $ANTHROPIC_API_KEY"
```

Priya can rebuild her inventory from `data` and follow `next_page` until nothing remains.